**How close to expiry can a token be when I hand it to a sandbox?**

*Sometimes a sandbox starts just as the Linked billing customer's stored access token is about to lapse. Can I write it anyway and rotate later?*

Only if it has more than 30 seconds left before its `expires_at`. That is the floor for any token written to a sandbox's credentials file, so refresh first when the stored one is closer than that.

For timing the rotation, it helps to know when the file gets reread. The Anthropic SDK reads it again during the last 2 minutes before `expires_at`. The Java SDK uses a shorter window, the last 30 seconds. These customer tokens come from Linked billing, part of Claude Platform OAuth, which is in beta.